Behind the `bash` tool in self-hosted Claude Managed Agents is a real shell. It runs on a worker, the program that takes work from your server and executes the agent's shell and file tools, and it carries that worker process's permissions and network access. The worker adds no isolation of its own. Whatever boundary exists comes from the thing the worker runs inside. For a worker that you launch yourself, use a disposable container or VM with nothing in it that you need to protect.